`ppc-ad-creative-brief` belongs to the PPC & Paid Media Skills plugin made by Automations.app and offered in the Claude marketplace. As the listing describes it, the skill drafts a differentiated ad creative matrix for paid search or social. The draft is built on verifiable claims and carries a testable message.